Real-time unified customer profiles with automated privacy controls, and a seamless experience across all touchpoints, each earn a retailer 5-6 points for AI readiness. One step down, at 3-4, are an implemented CDP (customer data platform) offering basic segmentation, and shared inventory visibility with some data flowing between channels. The 1-2 level means data split among POS (point of sale), e-commerce and loyalty without a unified view, and channels running independently. The first item in each pair belongs to the customer data infrastructure dimension and the second to omnichannel integration, as defined in Anthropic's Enterprise AI Transformation Guide for Retail.